**Our provisioning job for Claude Platform workspaces ran fine for months, then began returning HTTP 400 last night. I assumed our payload was malformed, but nothing changed.**

Read the error message before you debug the payload. If it says `Workspace limit reached`, the organization was already at its maximum number of workspaces when the job tried to create another one. That maximum is 1,000 per organization by default, and a creation attempt at the limit returns a `400` with exactly that message.

When you tally your workspaces to confirm, leave out the default workspace and any archived ones, since they don't count toward the limit. If your organization needs more than it is allowed, contact your account team.